**Q: In a claude-tag-oncall zoom, any blank space between two bars counts as a gap, including between parallel steps. Is that how it works?**

No. In a time chart zoom from Anthropic's claude-tag-oncall plugin, gaps are measured along the main chain only, from a step's end to the start of the next step under the same parent. Parallel steps are drawn as rows but never produce a gap. A gap is labelled when it is the largest in the range or at least 5% of it. A problem gap is a hatched span in the problem hue, never a solid bar, so a wait never looks like work. The caption states the zoomed range and names the largest main-chain gap with what the subject was waiting on.